Tomás runs a two-person translation agency and wants each agent job limited to twenty-five dollars. His first draft of the settings has the number 25.00, and his second has the string "25". Neither expresses what he means.

A Claude Managed Agents session budget (beta header `managed-agents-2026-04-01`) caps the spend of one session through `max_list_cost`. Its `amount` is an integer string in the currency's minor units: "50" is fifty cents and "2500" is $25.00, so "25" would cap the job at twenty-five cents. The value that Tomás passes as `budget` to `sessions.create` is:

```json
{"type": "limit", "max_list_cost": {"currency": "USD", "amount": "2500"}}
```

The amount stays a string and fractional cents are rejected, so no float rounding is ever applied. USD is the only accepted currency, whatever currency his agency bills its clients in.